A product manager for a financial-chart explainer proposes that the working model consult a second model for guidance mid-task, expecting better answers for less money. On Claude Platform this is the advisor strategy, built with the advisor tool, and Anthropic's tests do not support that expectation. On a coding benchmark it cost about 2.1 times the model alone and added about 1.4 extra calls per attempt. The coding gain was small and may be chance. On chart reading, the closest match to this product, quality went down.

The developer should try earlier levers such as prompt caching and effort first, and adopt an advisor only if it beats the single model's whole score-against-spend curve. When testing it, sum tokens over `usage.iterations`, since some are missing from top-level totals, and price `advisor_message` entries at the advisor model's rates.